**Q: Humans obviously understand posts best. So what's the downside of an all-human moderation team compared with Claude?**

Human moderation does excel at understanding semantic meaning, but it has three drawbacks. It costs even more than traditional ML methods, content has to wait to be reviewed, and you must hire a workforce fluent in each language that you support.

Simple automation has the opposite weakness: bag-of-words models and basic pattern matching often have difficulty capturing tone, intent and context. Claude addresses both needs by combining semantic understanding with moderation decisions that arrive quickly. It can also classify content in various languages without separate models or extensive translation processes.